**Troubleshooting: 400 errors from the prefix check in Claude conversations that used to work**

*Applies to:* the Claude API on models with preserved thinking, such as Claude Opus 5.5, Claude Sonnet 5.6 and Claude Haiku 5.5. The prefix check fails when something before a thinking block has changed, and the request can get a 400 error.

**The errors began after a deploy.** Compare `system` and `tools` with what each conversation sent before the release. New values are a change to every conversation already under way, and a patch that makes your code append-only can have the same effect. Send each running conversation the pair from its last successful request, and reserve the updated pair for new conversations.

**Rolling back made things worse.** A conversation's newest thinking was produced after the version used in its last successful request. Returning to an older version makes that thinking invalid, so track the version for each conversation.

**Only a forked branch fails.** Look at where the branch's instruction went. It belongs in the first new user message of the branch, or in a system message following that message, and the shared history should be untouched. If thinking blocks were copied into a conversation with a different history, they can't work there. Start that conversation from a summary.

**Failures follow a save and reload.** Inspect the serializer. Discarding unfamiliar block types, or reordering, merging or splitting blocks, alters what came before all later blocks. Send back each response's full `content` array in order.

**Only streamed turns are affected.** A custom parser may be dropping thinking blocks that received no text. Such a block is complete, with its reasoning encrypted in `signature`. The stream helpers in the Claude SDK keep it.